A wind farm operator uses Claude through Google Cloud's Agent Platform, and its organization has Enterprise Frontier Safeguards (EFS), under which encrypted copies of prompts and responses go to a bucket in the customer's own cloud account. An engineer scripting a new project's setup needs a programmatic way to say which bucket and which encryption key the project uses.

The data controls API does this. Anthropic added it in beta on November 24, 2026. It sets the Cloud Storage buckets and the Cloud KMS keys that EFS uses for a project on Google Cloud's Agent Platform.

The step cannot be fully self-service: setting a key or a bucket needs Anthropic's approval. The engineer's setup plan should therefore allow for that approval instead of assuming that the script alone completes the change.